**Hold: the async tools term for an unanswered `wait` call**

A hold is the period in which an application on the Claude Messages API has received a `wait` call and has not yet answered it. No API operation starts it, and no connection is open, because the response has already returned. The first of these events ends it:

- A running call has a result to send.
- The user sends a message.
- The time limit passes.

The application then sends the next request with its answer to the call.